**Q: What is Quillit, and is it something Anthropic makes?**

A: Quillit isn't an Anthropic product. It was developed by Civicom, and it uses Anthropic's Claude, through the Claude Platform, to streamline the qualitative research process for market researchers. Anthropic published a customer case study about Quillit, which lists it as a small professional services company located in North America. The case study says Quillit uses Claude to cut the time spent writing research reports by up to 80%, to ensure data security, and to uncover nuanced insights.